Kenji, a mobile developer, switched off Claude's reasoning step in Claude Code earlier in the day. Later he changes how hard the model should work, and the request fails. Two settings are in conflict: thinking, the reasoning Claude does before it answers, and the effort level. In Claude Code an effort level can be unavailable while thinking is turned off, which produces one of two request errors:

```
Effort '<level>' isn't available with thinking turned off on this model
effort '<level>' is not supported when thinking is disabled
```

Each message names the level that was refused, and the first ties the restriction to the model in use. What fails is the combination of that level with thinking off, so those two settings are the ones for Kenji to review.